Pub-quiz questions should feel fresh every week, so the author of a trivia generator has long passed randomness settings on each Python call to Claude. An older corner of the same project still uses a plain prompt-and-completion interface. He is planning the move to v1.0 of the Claude Python SDK and searches the code for anything that will not survive.

Python SDK v1.0, released on August 20, 2026, removed long-deprecated surface. The removals included:

- the `temperature`, `top_p`, and `top_k` parameters on Messages methods
- the legacy Text Completions API
- the tool runner's client-side `compaction_control`

His generator is affected by the first two, so the sampling arguments come out of the Messages calls and the Text Completions code has to be replaced. These three items are not the complete list. The v1 migration guide in the `anthropic-sdk-python` repository shows every change with before-and-after snippets.